An inline plain text `document` block carries its text inside the Claude Messages API request. Its `source` has `type` set to `text`, `media_type` set to `text/plain`, and the text itself in `data`. The optional `title` and `context` fields are passed to the model but are not cited from.

```json
{
  "type": "document",
  "source": {
    "type": "text",
    "media_type": "text/plain",
    "data": "Plain text content..."
  },
  "title": "Document Title",
  "context": "Context about the document that will not be cited from",
  "citations": { "enabled": true }
}
```

The alternative to the inline form is referencing an uploaded file by its Files API `file_id`.